Landing on a page headed **Security Center** after selecting a differently named menu item in claude.ai is expected and does not mean a wrong turn. The two names refer to one page. Its entry under **Organization settings** is called **Security posture**, and its URL follows the heading: https://claude.ai/admin-settings/security-center. A member whose roles give no access to this page cannot see it.